**`bundles.targets.retrieve` for Claude Tag (Anthropic TypeScript SDK, beta)**

`client.beta.organization.claudeTag.bundles.targets.retrieve` looks up one target of a Claude Tag bundle. Its leading argument is `targetID`, and a parameters object is second. The request it makes is GET /v1/organizations/claude_tag/bundles/{bundle_id}/targets/{target_id}, and the result is typed `BetaClaudeTagBundleTarget`. The method is found under the SDK's beta namespace.

```ts
// GET /v1/organizations/claude_tag/bundles/{bundle_id}/targets/{target_id}
// -> BetaClaudeTagBundleTarget
client.beta.organization.claudeTag.bundles.targets.retrieve(targetID, { ...params })
```